# Pre-delivery checklist for a tabular-review Google spreadsheet

Anthropic's claude-for-legal repository includes a corporate-legal plugin whose tabular-review skill builds a grid with one row per reviewed document. This checklist collects requirements from the skill's Google Sheets output spec that can be confirmed before the spreadsheet is handed over.

1. **All four sheets exist.** `Review` is the main grid, and `Flags` has one row per flagged cell. `_schema` holds the column definitions from `.review-schema.yaml`. `_summary` gives counts, flagged columns and a verification reminder. The last two are always written, exactly as in the skill's Excel spec.

2. **Nothing prohibited appears.** No cell shows a confidence percentage, no quote is truncated, and the data region has no merged cells. The Excel spec sets the same bans.

3. **Risky quotes are escaped.** Any verbatim quote whose first character is `=`, `+`, `-` or `@` carries a single-quote prefix (`'`), which stops Sheets from parsing it as a formula. Without the prefix, a clause that opens "- The parties agree..." renders as a formula error.

4. **Sharing is restricted.** Under the plugin's practice profile the grid is attorney work product. Claude is told to create it with owner-only sharing and to leave further sharing as a deliberate act by the user, who is told so. "Anyone with the link" is not the default.

5. **The size fits.** Sheets has a 10 million cell limit, which the spec says a legal review won't hit. An extreme request, such as 50,000 documents with 30 columns plus source columns, calls for a warning to the user.